A systems administrator at an architecture firm is tired of staff creating separate logins for each new tool. He wants access to the company's AI assistant managed from one place.

The Claude Enterprise plan, which Anthropic announced on September 10, 2024, includes single sign-on (SSO) and domain capture. Anthropic describes the pair as a way to securely manage user access and centralize provisioning control, where provisioning means setting up people's access. These two features belong to a set of security and administrative controls that Anthropic says the plan introduced to prioritize managing and protecting a company's sensitive data. To get the plan, the administrator's firm would contact Anthropic's sales team.